**I enabled a plugin in Claude Code, didn't like it, and want it off again in the same session. Am I going to pay to rebuild the prompt cache?**

Possibly not. Disabling a plugin that you turned on earlier in the same session makes Claude Code restore the request shape it had before. The prompt cache works by matching the start of each request, its prefix, against content the API recently processed, so the restored shape can match the earlier entry. If that older prefix is still inside its cache lifetime, your next request reads the older cache entry and skips the rebuild. The reuse depends on that timing, so undoing the change soon gives you the better chance of it.